An integration engineer is configuring an HTTP client for a Zoom calling project. He has a list of paths such as `/dialer/call-lists`, but he needs the address that goes in front of them, and he wants the machine-readable specification they came from.

The Auto Dialer reference in the Zoom plugin for Claude (repository anthropics/knowledge-work-plugins) gives both. The Zoom Auto Dialer API uses the base URL `https://api.zoom.us/v2`, so listing call lists becomes:

```
GET https://api.zoom.us/v2/dialer/call-lists
```

The canonical OpenAPI JSON, the document that formally describes the API's operations, is at https://developers.zoom.us/api-hub/auto-dialer/methods/endpoints.json. The methods and paths in the plugin's reference are generated from the `paths` object of the official Zoom API Hub, which is where his list of paths ultimately originates.